String-matching "Opus 5.6" against group labels would find nothing in Anthropic's example response from the Claude Rate Limits API organization endpoint, yet Claude Opus 5.6 does have limits there. Its ID, `claude-opus-5-6`, sits in the `models` list of group `rlg_01Hq7YkP3mZ9dTwRx4cVbN2s`, whose label reads "Claude Opus 5.5", and the two models count against the same limits. Code should check `models` to place a model in a rate limit group and should not infer the group from `group.display_name`, which can name fewer models than the entry covers.